**I assumed the Squarespace plugin for Claude could only read my customer list, with no way to add or change anyone. Is that how it works?**

That assumption is mistaken. The Squarespace plugin for Claude handles customer contacts with four tools, and two of them are for creating and updating:

- `squarespace_create_contact`
- `squarespace_get_contact`
- `squarespace_query_contacts`
- `squarespace_update_contact`

The get and query tools look contacts up, while the create and update tools add a contact or change one. According to the plugin's Claude marketplace page, people already selling on Squarespace can "keep your customer contacts up to date" in the same conversation where they check orders and manage products.